While filling in key instructions for a furniture maker, a developer at a supply-chain forecasting company copies an ID starting with `org_` from the account that her own team uses internally. Two things are wrong with that value.

With Enterprise Frontier Safeguards (EFS) on Claude Platform, the `customer-key-setup.md` template, which guides a customer through creating its own encryption key, has an `<ORGANIZATION_UUID>` placeholder. It must hold the ID of the organization that carries the customers' traffic, not the company's internal organization. It must also be the bare UUID, with the `org_` prefix removed.

She opens the organization settings page in the Claude Console (https://platform.claude.com/settings/organization) for the traffic-carrying organization, takes the UUID shown there, drops the prefix, and puts it in place of every `<ORGANIZATION_UUID>`. Together with the user profile ID, it ties the key to the furniture maker's account with her company.